**Timeline: Morgan Stanley's break-investigation agent**

A "break" is the finance term for a difference between records that don't match, and controllers are the Morgan Stanley finance staff who investigate breaks. The stages below follow the agent built to help them.

**Development.** Working with Anthropic, Morgan Stanley developed the agent in under five months. The model it was built with is Claude Sonnet 4.6.

**Production.** The agent had entered production by December 18, 2026, helping controllers with their investigations.

**December 18, 2026.** Anthropic's article "Morgan Stanley works with Claude to investigate financial differences and help fund administration" carries this date. It reported that the two companies had created agents that trace information and investigate exceptions, so that finance and fund specialists have more time for work requiring their judgment.

**Under way at that date.** Morgan Stanley was extending the approach beyond the one agent. It was building more of the controllers' expertise into agents across products, processes, and financial controls, and it was maintaining rigorous oversight while doing so.

**Planned at that date.** Morgan Stanley intended to move the agent from Claude Sonnet 4.6 to Claude Opus 5.5, which the article called a more powerful model. The article presented this as a plan, not as a completed change.